Tomás organizes a journal club and has three papers to mark up. One is saved on his computer, one is an arXiv link containing `/abs/`, and one is a bioRxiv page that he bookmarked. He is unsure which of these he can use as they are.

The PDF Viewer plugin from Anthropic's anthropics/knowledge-work-plugins repository supports three kinds of PDF source:

- **Local files**, given as file paths in the working directory.
- **arXiv**, where `/abs/` URLs auto-convert to PDF.
- **Any direct HTTPS PDF URL**, such as from bioRxiv, Zenodo or OSF. The PDF link must be used, not the landing page.

The saved paper works if it sits in his working directory, and the arXiv link works unchanged. For the bioRxiv paper he has to copy the direct PDF link instead of the bookmarked landing page. Opening remote PDFs requires internet access.